# Rollout plan: keeping a Claude Tag Bundle's plugin list in version control

**Goal.** Store the list of plugins that Claude loads in Slack in a repository, and apply it to a Claude Tag Bundle from a pipeline. A Bundle gives Claude tools in the Slack channels and workspaces it's attached to. The pipeline uses the Claude Tag API (beta, Claude Enterprise organizations only).

**Two known risks.** A key can put code into Claude's sessions, and certain organizations can't add plugins. Phases 1 and 3 address them.

**Phase 1: confirm eligibility.** Establish whether the organization is one of the "organizations with restricted changes," the group named in the warning about not being able to add plugins. Storing data outside the US places an organization in that group. Settle this before removing anything, since such an organization might be unable to add removed plugins back.

**Phase 2: vet the plugins.** Compare each candidate with the Claude Tag Bundle rules and limits, which say which plugins can be added and set out entry rules and limits. The API rejects plugins that don't meet the conditions.

**Phase 3: issue the key.** An Enterprise Admin API key needs nothing beyond `write:claude_tag` to add a plugin, which amounts to adding code to sessions. Give it to as few people as possible. The pipeline also needs `read:claude_tag` for the next phase.

**Phase 4: capture the starting list.** In Python:

```python
import anthropic

client = anthropic.Anthropic()

result = client.beta.organization.claude_tag.bundles.plugins.retrieve(
    "capp_011CZkZjLP1cWxj5EtMmdgbq"
)

for plugin_id in result.plugin_ids:
    print(plugin_id)
```

Commit the printed IDs. Read the list again before each update, because an update removes every plugin it leaves out, including one added in claude.ai after the last read.